**Q: I'm sure I used to see an Edit button on messages that were still waiting for Claude to answer in a Claude Desktop chat. Did I switch it off by accident?**

A release change accounts for it. Claude Desktop v19.9903.0 (2026-12-10) reverted the Edit button on messages that wait for Claude's reply in a chat. Your memory of the button is right, and that version took it back out. The change was listed among the general changes to the app, rather than the ones for Code or for third-party deployments. It concerned one specific case, which is a message in a chat that is still waiting for Claude's reply.